On Friday, a private equity vice president must send a buyout workbook to her firm's investment committee. She wonders whether checking the returns tab alone is enough.

The audit-xls skill, part of the earnings-reviewer plugin in Anthropic's anthropics/financial-services repository, points her to its model scope. That scope covers the whole workbook and is the deepest of the skill's three audits, beyond selection and sheet. It is meant for a DCF (discounted cash flow), LBO (leveraged buyout), 3-statement, merger, comps (comparable companies) or any other integrated financial model before it goes to a client or IC (investment committee).

The choice matters because model-integrity checks run only at model scope. Auditing one tab would give her the formula-level checks alone. At model scope, the skill tells Claude first to identify the model type as DCF, LBO, 3-statement, merger, comps or custom, and then to run the appropriate integrity checks.